**The Require trusted devices toggle for Team and Enterprise**

**Require trusted devices** is the toggle a Team or Enterprise Owner uses to demand verified devices from every member for Claude Code Remote Control. It is at **Organization settings > Capabilities > Remote sessions** (claude.ai/admin-settings/capabilities). Sessions that start after it is on need an enrolled browser, phone, or desktop app. Sessions that were already running aren't fully protected and can disconnect from Remote Control; members who see `Trusted devices now required` start a new Remote Control session. Owners should tell members about these effects before turning the toggle on.